Deduplication in a Claude Managed Agents reconnect loop should gate only the call to your handler, `handle(event)`. The terminal checks that end the loop run for every identified event, seen or not. If a `continue` skipped seen events, a terminal event already read from history would be passed over and the loop would never exit. In TypeScript, with `seenEventIds` filled from history and `stream` as the live session stream:

```ts
for await (const event of stream) {
  if (!('id' in event)) continue
  if (!seenEventIds.has(event.id)) {
    seenEventIds.add(event.id)
    handle(event)
  }
  if (event.type === 'session.status_terminated') break
  if (event.type === 'session.status_idle' && event.stop_reason.type !== 'requires_action') break
}
```